The Virtual Agent Knowledge Base Sync Pipeline is a use case in `zoom-general`, the cross-product reference skill of the partner-built Zoom plugin in Anthropic's knowledge-work-plugins repository. It syncs external knowledge content into Zoom Virtual Agent, using either web sync or custom API connectors. Three of the plugin's skills are needed to build it: `virtual-agent`, `zoom-rest-api` and `zoom-oauth`.